A vice president at a logistics company spends the first hours of each week catching up and wants a picture of how an executive might do it with AI help. Anthropic's article on how Slack builds human-agent teams offers Jaime DeLanghe, Slack's Chief Product Officer, as the example. "It’s Monday morning, and I’ve just had my daily briefing that an agent has built for me,” she says. Four more items were waiting for her review: a recap of the previous week's product workshops with flagged escalations, a report on AI developments across the web, briefings for the day's meetings, and a stale bio she had handed to an agent to rewrite. The article presents her morning as the handoff cycle in practice, where agents produce the material and a person reviews it and decides.